**I gave my Managed Agents agent a custom `run_tests` tool. How does my TypeScript code find out it was called, and should I just execute it whenever it is?**

The call shows up on the session's event stream as an `agent.custom_tool_use` event. `event.name` is the tool's name and `event.input` holds the arguments.

```typescript
// inside: for await (const event of stream) { switch (event.type) { ... } }
case "agent.custom_tool_use":
  console.log(`Custom tool call: ${event.name}`);
  console.log(`Input: ${JSON.stringify(event.input)}`);
  break;
```

Don't execute it unconditionally. The event's `evaluated_permission` field decides whether your client runs the tool. For `"allow"`, run it and send a `user.custom_tool_result`. For `"ask"`, get a decision first, send a `user.tool_confirmation`, and run the tool only if approved. The stream comes from `client.beta.sessions.events.stream(session.id)` in the TypeScript SDK.